Support agents at an online bookshop complain that a half-written reply in their Zoom Contact Center app shows up under the wrong customer when they jump between conversations. The team lead passes the bug to Amara, who maintains the app.

Her code stores one draft for the whole app, which assumes one conversation at a time. The Contact Center runbook in the Zoom plugin, part of Anthropic's knowledge-work-plugins repository, warns against that assumption. A single app instance can receive multiple engagement contexts, an engagement being one customer conversation. For chat, SMS and email workflows, an app should not expect only one active engagement.

The runbook's remedy is to persist draft and workflow state by `engagementId`. Amara changes the app so that each draft is saved under its engagement's `engagementId` and the matching draft is loaded when the agent switches.